Who acted, where, what happened, and when: each question has a matching filter on the Compliance API Activity Feed from Anthropic. For who, send `actor_ids[]`. For where, send `organization_ids[]`, keeping in mind that such a request omits activities belonging to an account. For what, pick from hundreds of types with `activity_types[]`. For when, bound `created_at` using `.gte`, `.gt`, `.lte`, or `.lt`. Passing several values to a bracketed parameter means repeating the parameter per value.